Fixing one 400 error on Claude Opus 5.6 can trigger another if the fix lands in the middle of a conversation. A change to a tool's schema counts as editing earlier turns, and by default such an edit returns a 400 error when thinking blocks are sent back. Where possible, developers introduce cleaned-up tool schemas in new conversations. The cleanup itself is still needed for strict tool use and structured outputs, because this model rejects most nonstandard keywords, meaning those outside JSON Schema.